Midway through a trip-planning conversation, a developer wants to slip in a reminder about the traveler's budget right after a flight search returns. He assumes he must abandon the SDK's loop and write his own. The tool runner, a beta helper in the Claude SDKs, supports this from inside its loop.

By default the runner keeps conversation state itself: after each turn with tool calls, it appends the assistant message and any tool results to its own history. Code takes over that history by modifying the runner's messages in the loop body. There are three reasons to do it: retrying a turn by discarding the response and resending, injecting a follow-up message, or building the tool result by hand. The budget reminder is the second case. The method depends on the SDK; Python has `append_messages()` and TypeScript has `pushMessages()` and `setMessagesParams()`.